**The schema migration is one-way**

The database migration included in the upgrade to self-hosted Claude Managed Agents 0.20.0 changes the database schema, and there is no way to reverse it. A rollback might therefore require restoring a backup, and a restore discards everything written after the backup was taken. Once the new release is prepared, hold on to the old archive, the old images and the old settings, since they are what a rollback uses.